**Q: We announced Claude Code to the whole engineering org, and usage is flat. I assumed a rollout announcement would be enough. Why hasn't it caught on?**

A rollout announcement alone rarely produces adoption of a developer tool. According to the Claude Code champion kit in the Claude Help Center, the most common reason adoption stalls is that people don't know where to start.

What gets someone from curiosity to a first attempt is an example from a colleague they trust, drawn from the same codebase, the same workflows and the same constraints. Documentation can describe what Claude Code is able to do, but tools spread when a trusted person demonstrates they are worth the effort. Ask an engineer who already uses Claude Code well to make that experience visible to the team.